The `rivet-sdk` skill of the partner-built Zoom plugin for Claude covers Zoom Rivet, a Node.js server framework, and hands some requests to sibling skills. If the user is focused on Zoom Team Chat app cards or command behavior, it tells Claude to chain with `team-chat`. If the user needs an SDK embed, meaning the Meeting SDK or Video SDK client runtime, it tells Claude to route to `meeting-sdk` or `video-sdk`.